# Objections and replies: should an Agent Skill bundle large references?

An Agent Skill is a directory that Claude works from: a `SKILL.md` instruction file and supporting files on a filesystem. Teams often argue over how much supporting material to include. Three common objections follow, each with a reply.

**"Complete API docs will crowd the context window."** Bundled material has no context penalty until it is accessed. Complete API docs, extensive examples and large datasets can all ship with a Skill, because reference files, data and documentation use tokens only once Claude actually reads them.

**"With several domains in one Skill, every question pays for all of them."** The filesystem-based model lets Claude load selectively, which is known as progressive disclosure. Picture `bigquery-skill/`, whose `SKILL.md` is an overview pointing to three files under `reference/`: `finance.md` for revenue metrics, `sales.md` for pipeline data and `product.md` for usage analytics. For a question on revenue, Claude reads `SKILL.md`, follows the reference to `reference/finance.md`, and uses bash to read that file alone. The pipeline and usage files take up zero context tokens until they are needed.

**"More files make the right one harder to find."** This concern is answered through organization and testing. Arrange directories by domain or feature so that content is discoverable:

- Good: `reference/finance.md`, `reference/sales.md`
- Bad: `docs/file1.md`, `docs/file2.md`

After that, test file access patterns. Send the Skill real requests, such as one about revenue and one about pipeline, and verify that Claude can navigate the directory structure to the file each request needs.